**One workspace is enough to make a storage record undeletable**

Once any workspace has used your customer-owned Cloud Storage bucket under Enterprise Frontier Safeguards (in beta), you lose the ability to delete Anthropic's record of it, which the Admin API calls an External Storage. Picture a team that tried a bucket in a single workspace and later detached it. The record still reports `active` or `draining`, so the team has to go to its Anthropic account team. A delete sent anyway fails, and `error.details.error_code` reads `external_storage_in_use`.